A site-migration tool has an agent working through hundreds of pages when its operator realizes that a tool's permissions are too loose. She wants them tightened now, while the agent is visibly busy.

Claude Managed Agents (beta) requires a session to be `idle`, meaning waiting for input, before its agent configuration can be updated. A session in `running` has to be brought to a stop first:

1. Send a `user.interrupt` event by itself, with no other events alongside it.
2. Wait until the session's status becomes `idle`.
3. Send the update with the revised `tools` array, which replaces the old one in full.

Two cautions apply. If the session uses async tools, the interrupt ends the work that the agent is waiting for. And if a workflow run is open, the update returns a 400 error even after an interrupt, because interrupting doesn't end a run.